Encoded newlines (`%0A`) stopped being rejected in Claude Code deep links on April 2, 2026. From version 2.1.91 onward, a link could therefore carry a prompt that spans several lines, with `%0A` marking each break. The link format that received this multi-line support is `claude-cli://open?q=`, where the prompt text follows `q=`.